A fallback model that takes over before a Model Context Protocol (MCP) tool returns its image can cause that image to be left out by the MCP connector (beta) of the Claude Messages API. Two more request-level factors can have that effect despite the `mcp-client-2026-11-21` header: tool result clearing being turned on, and the request including a tool or MCP server that the API recognizes as a health or finance service. In each case omission is possible, not certain, and a `text` block replaces the missing image.